# Questions and Answers: Checking a Zoom Team Chat Setup

The answers below come from `build-zoom-team-chat-app`, the Team Chat reference skill in the partner-built Zoom plugin for Claude.

**Who is allowed to build a Zoom Team Chat integration?**
The developer needs a Zoom account. On that account, the person must be the owner or an admin, or must have the "Zoom for developers" role enabled.

**Where is the "Zoom for developers" role switched on?**
It is enabled by going to User Management, then Roles, Role Settings and Advanced features, and enabling Zoom for developers there.

**Which OAuth URLs should the app use?**
Authorization happens at `https://zoom.us/oauth/authorize`, and tokens come from `https://zoom.us/oauth/token`.

**What if the token request returns a 404 or an HTML page?**
The skill's OAuth endpoint sanity check covers this case. When `/oauth/token` returns 404 or HTML, the app should use `https://zoom.us/oauth/token`.

**Which endpoint and scopes send a message as a user?**
That is the job of the Team Chat API, the user-type integration. The app calls `POST https://api.zoom.us/v2/chat/users/me/messages`, and the skill names two scopes for it: `chat_message:write` and `chat_channel:read`.

**Can a bot reuse that setup?**
The skill treats the Team Chat API and the bot-type Chatbot API as separate integration types that are not interchangeable. It warns that picking the wrong one early causes auth, scopes and endpoints to mismatch, with a failed implementation as the result.